Data handling for Claude Managed Agents (beta), event deltas included, comes down to two statuses. HIPAA: not eligible, and this applies to all Managed Agents sub-features. Zero data retention (ZDR): not eligible, with one exception for self-hosted Managed Agents under Legacy ZDR. The endpoints covered by these terms are `/v1/agents`, `/v1/sessions`, and `/v1/environments`. Event deltas are the live previews of response text available on session streams.